**Prompt caching with async tools**

Prompt caching is supported with async tools on the Claude Messages API. A late result (a further `tool_result` sent after a call was answered with `status: "running"`) goes at the end of `messages`, so cached content usually stays intact. Three cases differ. Adding the wait tool changes `tools` and invalidates the cache. After an empty response or one you leave out, a late result can invalidate the cache from the previous result on. Right after a response that ends at a `compaction` block, it can invalidate the cache from the call's latest result before the block on.